**What header-only `injection_location` does and does not do**

`injection_location` (Java and PHP `injectionLocation`, C# and Go `InjectionLocation`) selects which part of a request receives the real secret of an environment variable credential in a Claude Managed Agents (beta) vault. Confirm that the service reads its key from a header, then set:

```json
{"header": true, "body": false}
```

Bodies are turned off because they are often assembled from content the agent reads, which leaves a key more exposed. The setting has two limits. Code can still use the key on every host the credential allows, and a service expecting the key in the body gets the placeholder and rejects the request.